An orthopedic surgeon plans to test a knee brace that anyone can already buy, but his team has swapped its hinge for the trial. He wonders whether either detail needs a mention. Both do, under Section 6.1.1 (Study Intervention Description) of the FDA Clinical Protocol Template that comes with the clinical-trial-protocol skill in Anthropic's anthropics/healthcare repository. That subsection asks the protocol to indicate whether the study intervention is commercially available and whether it is being used in accordance with its approved labeling. For a device, it also asks the writer to note any modifications performed for the study. His 6.1.1 text therefore states that the brace is on the market, says whether the trial use matches the approved labeling, and records the changed hinge as a study modification.